**Which project files travel in an export**

A user of Claude Desktop on third-party (3P) who exports data gets project files from a few specific places. These are the files added under **Files**, the folders there that **Merge into existing** added, and each project's folder that sits directly inside the **Projects** folder of the Claude files folder, which defaults to `~/Claude/Projects`. A project with several chosen folders in that location has just the first one exported. Starting with version 20.24353.0, project folders are also picked up from a `Claude/Projects` folder that the app made inside an allowed folder.